Ravi's document archive serves its resource list over the Model Context Protocol (MCP) in several pages. Old entries at the front almost never move, while the last page gains items daily. He would like clients to keep the early pages longer.

MCP proposal SEP-2549 (created 2026-04-09, Final) allows that. When a list result is paginated, meaning it includes `nextCursor`, each page is independently cacheable and carries its own `ttlMs`, a freshness lifetime in milliseconds counted from when that page was received. Servers MAY return different `ttlMs` values on different pages, so Ravi sets a longer one for early pages and a shorter one for the last. The field `cacheScope`, which says who may cache a response, cannot vary: servers MUST apply the same value to all pages of a given list request. If page one is `"private"`, every later page is too. The current specification supersedes this historical proposal.